A spreadsheet of cloud resources at a board-game publisher has two columns for each Google Cloud project, one with the ID and one with the number. The developer of a rules-checking helper needs Anthropic to verify one of those projects and doesn't know which column to copy.

The link form in Anthropic's Verification Portal, where cloud accounts are linked to an Anthropic organization, takes the project ID. The project number is the wrong value for that field.

After he clicks **Next**, the portal shows a setup that a Google Cloud project owner runs in that project, exactly as shown. It gives Anthropic read-only access to two things: the project's basic details and its IAM policy.

The number does turn up later. Once the project is linked, the portal lists it by project number, not by the project ID that he entered.